The regular vulnerability scans of a payments repository have gone quiet, and the engineering manager can't tell whether someone paused them, shelved the whole project or edited its settings.

One activity type in the Compliance API covers all three possibilities. In the feed at `GET /v1/compliance/activities`, `claude_code_security_scan_project_updated` is recorded when a Claude Code Security scan project is created, archived, unarchived or migrated to a new product experience. The same type appears when a user pauses the project's scheduled scanning, unpauses it, lifts a billing pause on it or changes the project's settings.

```http
GET /v1/compliance/activities?activity_types[]=claude_code_security_scan_project_updated
```

This type concerns the project as a whole. A single scan run that is archived, unarchived or resumed after a billing pause is logged separately, as `claude_code_security_scan_run_updated`.